**Tracing an MCP tool back to its server**

A tool whose name matches `mcp__*` is served by an MCP server, and a TypeScript Agent SDK application can find out which server that is and where its definition originated. The registered server name arrives in `name`, and it matches what `mcpServerStatus()` reports, so the two can be compared. The origin of the definition arrives in `source`. Starting with Agent SDK v0.3.274, both values come in an object of type `McpServerProvenance`.

```typescript
type McpServerProvenance = { name: string; source: string; built_in?: true };
```